An Enterprise user whose Chrome side panel still shows the classic experience is waiting on an owner's action. On Enterprise plans, the panel becomes a Claude Cowork session only after an owner has turned on both Claude in Chrome and Cowork in the cloud, and the classic version remains in use up to that point. Running as a Cowork session is how the Claude in Chrome side panel otherwise operates on paid plans.